# Troubleshooting a Claude plugin's listing and connector

A Claude plugin is a folder of skills, MCP connectors, commands, or agents that developers can submit to Anthropic's directory. The entries below cover problems with submitting one and with connecting its MCP server after installation.

**The README looks long enough but falls short of the minimum.** The directory needs a `README.md` in the plugin folder containing 40 words or more. Text in code blocks is ignored, so a file made mostly of sample commands can miss the minimum. Add prose outside the code blocks.

**Validation blocks the plugin over its license.** The plugin has no `LICENSE` file in its folder and no `license` field in its manifest, `plugin.json`. This can happen after someone deletes the field from a manifest that relied on it. Restore the field or add the file, since either one satisfies the directory.

**The plugin's repository is private or not on GitHub.** Repositories on github.com are where the directory reads plugins from. Put the plugin folder in a GitHub repository, and switch the repository to public before the listing goes live.

**A user on claude.ai or in Cowork has the plugin but hasn't signed in to its server.** The server entry from the plugin's `.mcp.json` file appears on the plugin's **Connectors** tab. The user adds or connects it there and signs in through the server's OAuth flow.

**A member of a Team or Enterprise organization needs the connector.** On those plans the order matters. An Owner first adds the connector for the organization, and each member then connects with their own account.